**Question: My code renders `content` from the Claude Messages API right away and only looks at the metadata afterward for logging. Anything wrong with that order?**

Yes, reverse it. Read `stop_reason` before you touch the content. If its value is `"refusal"`, a safety classifier (a check on requests and responses) declined the request, and the response holds either nothing or only part of an answer. The HTTP status is 200, so nothing upstream warns you.

On a refusal, throw away any partial output instead of displaying it. In its place, show the `explanation` from the `stop_details` object, or a message you wrote yourself. Keep your own message ready in any case, because `explanation` can be `null`.